**Minimum config for `anthropic_beta_organization_webhook`?**

Two arguments are required by this resource of the Anthropic Terraform provider. `enabled_events` is a Set of String naming the event types to deliver to the endpoint, and it must list at least one. `url` is a String, marked Sensitive, holding the HTTPS URL that deliveries are sent to. The other arguments, `name`, `description` and `betas`, are optional.

```terraform
resource "anthropic_beta_organization_webhook" "example_beta_organization_webhook" {
  enabled_events = [
    "user_profile.enforcement_action_opened",
  ]
  url = "https://example.com/anthropic-webhooks"
}
```